# Troubleshooting: team NDA reviews with Claude Docs and skills

These entries cover an NDA review that Claude wrote as a doc in Claude Docs, and a saved skill named `nda-first-review`. A skill is a saved workflow that Claude runs when you type `/` and its name.

**The deal owner can't open the review.**
A doc in Claude Docs is closed to other people until it is shared. Click **Share** and give the deal owner edit access.

**The deal owner wants an answer from the lawyer rather than from Claude.**
The **Send to Claude** box must be unchecked. To ask the author about something the review didn't cover, the deal owner selects the text, clicks **Comment**, clears that box, and posts the question.

**A thread settled on a correction, but the review still reads the same.**
Ask Claude for the edit. Reply in the thread, check **Send to Claude**, and state what should change. Claude can then make that edit in the doc.

**A reviewer can't edit the skill you shared.**
That is expected, because shared skills are view-only. Every reviewer who turns the skill on and types `/nda-first-review` runs the steps as you wrote them. If a reviewer isn't getting your process, confirm that they have turned the skill on.

**You can't save the review as a skill because skills are off for you.**
Hold on to the first message you used to request the review. Sending it again with the next NDA takes the place of the skill.